Two tickets land on the same developer's desk at a natural history museum that uses Claude Enterprise. The curators' manager wants to stop any one curator from going past a set amount and to answer their pleas for more. The accountant wants a chart of Claude costs per person across the exhibition season.

These jobs belong to different APIs. The manager's ticket fits the Spend Limits API, which is offered to Claude Enterprise organizations only. It puts a spend limit on each member, reveals which level a member's limit is inherited from, and lets an admin review, approve or deny requests for a higher limit.

The accountant's ticket is reporting. Usage and cost broken down per user or per time bucket come from the Analytics APIs or the Usage and Cost Analytics API, so the chart should be built on one of those.